**`availableModels` and blocked family aliases**

`availableModels` is an allowlist of models, and Claude Code checks the model it selects for an agent team teammate against it. If the blocked value is a family alias such as `opus`, then on the Anthropic API and Claude Platform on AWS the teammate runs on the newest version of that family the allowlist permits. This substitution doesn't operate on providers with provider-specific model IDs; there a blocked alias falls back like any other blocked value. Agent teams are experimental.